Atomic Agents, a Claude marketplace plugin for building AI agents with the Atomic Agents framework, has three features that its listing names together: guided workflows, progressive-disclosure skills, and best practice validation. The listing mentions best practice validation twice, once in the short summary at the top of the page and again in the longer description of the plugin.